An applicant's resume and contact info can come from either of two places when applying for a job in a chat with Claude. They may already be on the applicant's ZipRecruiter profile, in which case Claude can use them, or the applicant can provide them during the conversation. Any screening questions are handled in the chat too, with Claude guiding the applicant through them. The ZipRecruiter plugin for Claude provides this application flow.